**Reusing an OpenAPI schema for Claude structured outputs in Ruby**

An OpenAPI spec may already describe the JSON that an application wants from Claude. In the Claude Ruby SDK that schema can travel as an ordinary hash. Clean it first: remove keywords that are not part of JSON Schema, such as `nullable`, remove unsupported features because the API answers them with a 400 error, and give every object `additionalProperties: false`.

```ruby
schema = {
  type: "object",
  properties: { city: { type: "string" } },
  required: ["city"],
  additionalProperties: false
}

client = Anthropic::Client.new
response = client.messages.create(
  model: Anthropic::Model::CLAUDE_OPUS_5_6,
  max_tokens: 1024,
  messages: [{ role: "user", content: "The meetup is in Lisbon." }],
  output_config: { format: { type: "json_schema", schema: schema } }
)
```

The hash belongs under `output_config`, then `format`, then `schema`, beside `type: "json_schema"`.